"Can we show which staff member was behind each room swap?" asks the manager of a karaoke bar chain whose booking agent changes reservations through an MCP server. The agent runs on self-hosted Claude Managed Agents, whose server signs a short-lived token naming the agent.

When single sign-on is in use, the token of a tool call can include two more claims, `actor_sub` and `actor_iss`. They name the caller that created the session, and the MCP server can record them next to the swap.

The label on that record needs care. `actor_sub` doesn't mean the caller approved the call, because the model chooses each call. "Session started by" is accurate, while "approved by" is not. The claim can also be absent, for example on a subagent's call or in a session created by the server API key.